**Q: When I pass `query` to a HubSpot CRM search, which fields does it actually look in?**

That depends on the object type. For `POST /crm/v3/objects/{type}/search`, the hubspot-api skill's reference in Anthropic's claude-tag-plugins repository lists these default searchable properties for the `query` field:

- **contacts:** `firstname`, `lastname`, `email`, `phone`, `hs_additional_emails`, `fax`, `mobilephone`, `company`, `hs_marketable_until_renewal`
- **companies:** `name`, `domain`, `website`, `phone`
- **deals:** `dealname`, `pipeline`, `dealstage`, `description`, `dealtype`
- **tickets:** `subject`, `content`, `hs_pipeline_stage`, `hs_ticket_category`, `hs_ticket_id`

A property such as a contact's `jobtitle` or a deal's `amount` does not appear among these defaults.